**What do Managed Agents live-preview events actually look like on the wire? I'd like to write my parser first.**

Once a Claude Managed Agents stream connection opts into previews with `event_deltas[]`, you will meet two shapes. As a previewed event begins, an `event_start` announces the upcoming event's `type` and `id`. When that event is an `agent.message`, `event_delta` events follow with incremental text:

```json
{"type": "event_start", "event": {"type": "agent.message", "id": "sevt_01abc..."}}
{"type": "event_delta", "event_id": "sevt_01abc...", "delta": {"type": "content_delta", "index": 0, "content": {"type": "text", "text": "Here is the summary"}}}
```

The identifier sits in a different place in each: nested at `event.id` in `event_start`, and top-level as `event_id` in `event_delta`. The text fragment is at `delta.content.text`, and `delta.index` says which content item of the message it belongs to.